`doc-ask` is the decision block of html-plan, a plugin in Anthropic's claude-plugins-community repository, and it is a form. Radios pick one option, and checkboxes that share one `name` pick several. `<textarea name>` and `<input type=text name>` take text, `<input type=range name min max value>` is a scale, and `<ol class="rank" data-name="x"><li data-value="a">` is drag to rank. `<div class="opts-row">` lays short options side by side.

```html
<doc-ask id="retry">
  <p>Should a failed send retry on its own?</p>
  <label><input type="radio" name="retry" value="3" checked> Yes, 3 times, 5 minutes apart</label>
  <label><input type="radio" name="retry" value="no"> No <small>the user presses “Try again”</small></label>
</doc-ask>
```